**Why no names show up in a team report**

Chen manages an engineering department at a robotics company on Claude Enterprise and runs reports on its Claude usage without being an admin. He notices that his results show no user emails and wonders whether he missed an option.

Chen is a smart reports delegate. The view that shows user emails and session IDs is called the attributed view, and it appears only when the organization's **Allow attribution to individual users** setting is on. With that setting off, the attributed view isn't shown to him.

Delegation doesn't loosen anything else either: the same privacy guardrails apply to reports that delegates run as to other smart reports. Whichever view Chen has, smart reports are for understanding adoption and planning investment in Claude, and should not be used for evaluating individual performance or making employment decisions.